Setting `Cross-matter context:` to `on` in the practice-level CLAUDE.md of Anthropic's litigation-legal plugin (claude-for-legal repository) permits reading across matter folders under one condition. The `matter-workspace` skill says a skill may do so only when the user explicitly asks, as in "compare our position on liability caps across the last five vendor matters". Even with the flag on, the default is to load only the active matter unless the user asks for a cross-matter view.